Suppose every rule that covers `src/app.go` in an enforced Claude Approvals policy has an `if` condition, and on a given pull request all of those conditions are false. The rules still cover the file, since coverage generally ignores `if`, but none of them applies. Provided that the file isn't a protected one (a file that controls review, such as a policy file), the check fails. Its title names the file, for example **No rule applies to "src/app.go"**.